**Session created fine, but `data.csv` never shows up**

*This Python call succeeds, yet my agent can't find the CSV in our self-hosted sandbox. What did I get wrong?*

```python
session = client.beta.sessions.create(
    agent=agent.id,
    environment_id=environment.id,
    metadata={"input_file": "s3://my-bucket/data.csv"},
)
```

The call is correct. It creates a Claude Managed Agents (beta) session for your existing agent and environment, and it records the S3 path as a file reference in `metadata`. It doesn't move any data, because Anthropic doesn't mount files into self-hosted sandboxes. The missing piece is in your launch code. Have the spawn script or `--on-work` handler retrieve the session with `GET /v1/sessions/{session_id}`, read `input_file` from `metadata`, and download `data.csv` into the working directory before any tool runs.